One working thread is enough to make an entire Claude Managed Agents (beta) multiagent session report that it is running. Suppose a coordinator agent has delegated to three subagents, and two of their threads are `idle` while the third is still `running`. The session shows `running` in that case, because thread statuses are aggregated into `session.status`.